At least 70% correct or partially correct diagnoses, and not one harmful grade: that is the threshold newly mined playbooks must reach in Anthropic's On-Call Kit. Falling short leads to applying the human-reviewed proposed diffs and repeating the replay on a fresh set of holdout incidents. Relaxing the threshold is ruled out, and the kit says "thin history means more mining, not more optimism." The threshold is the Phase 3 setup gate in `eval/replay.md`.